Which data falls under an organization's own key, which data Anthropic's key keeps encrypting, and which features get switched off or altered are questions with a separate answer for each product. An organization on Claude Enterprise therefore checks the coverage for Claude Enterprise, and one on Claude Platform checks the coverage for Claude Platform. This product dependence is a property of customer-managed encryption keys (CMEK), the option to have certain Claude data at rest encrypted with a customer's key.